Claude's data export contains your saved monthly recaps, which are the summaries of your topics and activity offered on Free, Pro, Max, and Ultra plans. It doesn't contain the list of chats that a given recap used. You get the recap itself, unless you deleted it or the app hid it for a reason such as replacement by a newer recap, but no accompanying list of the conversations it was generated from.